`InputRequiredResult`, the response by which a Model Context Protocol (MCP) server asks the client for more input, is limited to four client requests in proposal SEP-2322, Multi Round-Trip Requests (created 2026-02-03). Servers MAY send it in response to `GetPromptRequest`, `ReadResourceRequest`, `CallToolRequest` and `GetTaskPayloadRequest`. They MUST NOT send it on any other client request. This rule builds on SEP-2260 and further restricts when a server can send a server-initiated request to the client.